Before deleting anything from her laptop, Ingrid, a geologist who scripts her own data cleanup, likes to see exactly what would go. She has been guessing on paper which Claude Code plugin dependencies are no longer in use.

`claude plugin prune` has a preview mode that replaces the guesswork. The command removes orphaned dependencies, meaning auto-installed plugins that no installed plugin needs anymore, and the `--dry-run` flag makes it list them without removing any:

```bash
claude plugin prune --dry-run
```

Claude Code lists the orphaned dependencies and ends the output with `(dry run — nothing removed)`. If Ingrid has no orphans at all, she instead sees a line that starts `Nothing to prune`.